**`properties`, `required` and `additionalProperties`**

These three keys are the main parts of a JSON schema for structured outputs, the Claude API feature that makes Claude's reply follow a schema. They sit alongside `"type": "object"`. The `properties` key lists each field and its type, `required` names the fields that every reply must include, and `additionalProperties` is set to false. Written as a Python dictionary:

```python
SCHEMA = {
    "type": "object",
    "properties": {
        "unit": {"type": "string"},
        "urgent": {"type": "boolean"},
    },
    "required": ["unit", "urgent"],
    "additionalProperties": False,
}
```